Hikers ask a trail app about routes from its own guide database and about today's closures on park websites. The developer wants both kinds of answer sourced, and only park sites consulted.

For the guides, pass matches as search results: content blocks holding your own results, each with a source and a title. Claude can cite them the same way it cites web search results.

For closures, Claude Platform has two server tools. The web search tool searches the web for current information, and the web fetch tool gets the full content of web pages and PDF documents at given URLs. Web domain restrictions, lists of allowed or blocked domains, control which sites both tools can reach. With dynamic filtering, Claude writes and runs code that filters search results or fetched content before it reaches the context window.